**Can I treat `workspace_id` as a security boundary for my Google Cloud credentials in the Anthropic Terraform provider?**

No. On Claude Models on Google Cloud (Anthropic managed), your cloud's IAM determines what your cloud credentials can reach, and `workspace_id` doesn't. The same rule applies on Claude Platform on AWS.

On these two platforms, the provider block's `workspace_id` has a different job: it names the workspace that the provider acts in, and it takes the place of the `organization_id` argument that a provider block requires on the Claude API. The workspace it names has to exist before you run `terraform plan`, so have it created ahead of your first plan. To narrow what a pipeline's credentials can touch, change its permissions in Google Cloud's or AWS's IAM.